Lucía had installed a plugin to review the project notes that Claude relies on in her game studio's codebase. Sitting down to use it, she realized she didn't know how to start the review.

In the CLAUDE.md Management plugin, the audit is triggered by saying a phrase to Claude. The listing gives two:

```
audit my CLAUDE.md files
```

```
check if my CLAUDE.md is up to date
```

Either one triggers the audit skill, named `claude-md-improver`. The skill scans the repository for all CLAUDE.md files, which hold project memory, evaluates them against quality criteria, and generates a report with scores and grades. The plugin's slash command, `/revise-claude-md`, does a different job: it captures learnings after a session, so it isn't how Lucía starts an audit.